Carlos builds a hobby game in Claude Code using auto mode, in which a classifier blocks actions it judges irreversible, destructive, or aimed outside his environment. After a few blocks, a pop-up appears when Claude finishes responding. He doesn't want to deal with it now, though he may want the help later.

The dialog is titled "Teach auto mode about your environment?". Claude Code shows it at the end of a turn once auto mode has blocked several actions and there are still no `autoMode.environment` entries, the list of trusted repos, buckets, and domains. It offers to run `/auto-mode-setup`, which drafts those entries.

Selecting **Don't show again** stops the offer but keeps the command, so Carlos can type `/auto-mode-setup` whenever he's ready. On his Pro plan the command needs v2.1.228 or later (v2.1.233 on native Windows).